**Our logs show Claude Desktop launching something called `claude-make-data-folder.exe`. Never seen it before. Is it really part of the app?**

Yes, it belongs to Claude Desktop. Starting with version 7.37095.0, the app runs `claude-make-data-folder.exe` to create the application-data directory for a user who doesn't have any data yet. This applies on Windows 10 version 21H2 or later and on Windows Server 2022, but not with the Microsoft Store package. To confirm that it's the real program, look for it in the installed app's `resources` folder and check that its publisher is `Anthropic, PBC`.